**File checks on the second call of a Claude upload**

The file checks come after a remote MCP server has validated `requestState` and the call, under the experimental `io.modelcontextprotocol/files` extension. If the upload target can still overwrite the staged file, the server copies it to a staging place that is new for each call and that the target can't write, then works from the copy. It confirms with storage that each targeted file arrived and checks its size. It checks the bytes if the tool restricts the type, and verifies the digest if the schema requires one. A failed check returns `isError: true`, and the tool doesn't run.